The Usage page, a smart report, and a survey form a sequence in Claude Enterprise for learning who is reaching a spend limit and what they are working on. The Usage page identifies the group that spends the most time at its limit. A smart report scoped to that group shows its work and the spend attached. A survey sent to the same group asks what the work is worth to them. Smart reports, which Claude writes from sampled sessions, are off by default and shouldn't be used for evaluating individual performance or making employment decisions.